The Spec Recommendation rules of SEP-2133, the Final Model Context Protocol proposal created 2025-01-21, cover how extensions are referenced. The SEP planned a new page at modelcontextprotocol.io/extensions with links to each extension's specification. The core specification MAY link to relevant extensions as well; its authorization page, for instance, may link to ext-auth extensions. Those extensions MUST be clearly advertised as optional, and the references SHOULD be links only, without copied specification text.